**Troubleshooting the 4D workflow: common misreadings**

These entries are for educators applying the 4D workflow (Delegation, Description, Discernment, and Diligence) taught in Claude Academy's AI Fluency for K-12 Educators course.

**"The AI finished the draft, so I marked the task complete."**
The course places you in the loop, and the end of the AI's response is not the end of the work. Its end-to-end 4D workflow exercise supplies two questions to ask of the final output: whether you would put your name on it, and whether you need to be transparent with anyone about how it was produced.

**"I had to go back and redo an earlier step."**
Looping back is expected. In practice the four Ds play out dynamically, with the adjustments and course corrections that real work involves.

**"My result was good, so I assume I have learned the skill."**
The lesson "Tying it all together" names the skill being built as owning the process, not the output. Look at how you reached the result as well as at the result itself.

**"I no longer notice myself using the four Ds."**
This can be a sign of progress. According to the course, the 4Ds become invisible when they are used well, and they come to feel like how you work instead of a framework that you follow.

**"This seems meant for special projects."**
The course teaches that the full 4D workflow can be applied to the work you do every day.